**`--debug` output in the `ant` CLI for API version `2026-10-21`**

`--debug` makes the request log of `ant`, the Anthropic CLI, visible, and that log keeps the API key redacted. In version 2.0.0, the first release to use Claude API version `2026-10-21`, the credential line changes because the key is sent as a bearer token, whether it came from `ANTHROPIC_API_KEY` or was piped to `--api-key-stdin`.

```text
# Before
X-Api-Key: <REDACTED>

# After
Authorization: Bearer <REDACTED>
```